Timing determines whether a Claude chat or a cloud session can be preserved, because the export has to happen before the deletion. It makes no difference whether a user removed the chat in claude.ai, the organization's retention policy cleared the content, a remote session was deleted, or an integration performed a hard delete through the API. In all four cases the Compliance API has no means of restoring what is gone.